**A review that no longer fans out into many helpers**

Before opening a pull request, Gareth always asks Claude Code to look over his changes with the `/code-review` command. He was used to seeing a crowd of helper agents start up. After an update the review runs without them, and he worries that something is misconfigured.

A release changed this on purpose. Claude Code 2.1.274 (September 17, 2026) moved `/code-review` to leaner inline review prompts instead of spawning many review subagents, the separate helper agents he had been watching. The condition is the model: the change applied to every model that has no tuned settings of its own.

Gareth runs the command the same way as before:

```
/code-review
```

If his model has no tuned review settings and `claude --version` reports 2.1.274 or later, a review without many subagents is the expected behavior.